**I rescued a stored chat that was failing Claude's thinking check on each request. It works now. Can I close the ticket?**

Close the rescue, but keep the investigation open. A saved session that fails the Claude API's preserved-thinking check on every request has the edit stored in its history: something before a `thinking` block was changed and saved that way. Sending `prefix_mismatch_behavior: "drop_block"` with its beta header for the whole session, or stripping the invalid thinking by hand, gets it running again. Thinking produced from then on stays valid as long as nothing before it changes again. Neither remedy touches the code that made the edit, so find that edit, or new sessions can hit the same failure.